A pharmacologist planning animal studies asks how long a designed miniprotein will last in the bloodstream, and searches the computational report for an estimate that is not there.

The omission is deliberate. Anthropic's binder-gauntlet back-tests page (`backtests.md` in the anthropics/life-sciences repository) predicts no pharmacokinetics, meaning how the body clears a drug over time, because at this size they are set by format, not sequence. It says an unmodified protein this small is filtered by the kidney within hours, and that half-life comes from an Fc, an albumin binder or a polymer.

So the charge, hydrophobicity and liability ranges that the page computes for its 24 reference proteins will not answer her question. The decision that governs duration in circulation is which format the binder is built into, and comparing candidate sequences on those descriptors does not replace that decision.